Starting an SSO login creates an `sso_login_initiated` activity before sign-in has finished. The Claude Compliance API Activity Feed describes such pre-sign-in actions with `unauthenticated_email_address`, `ip_address` and `user_agent`, under the type `unauthenticated_user_actor`. Changes pushed over SCIM directory sync by Microsoft Entra ID, Okta, JumpCloud or another identity provider look different. They are identified by `workos_event_id`, `directory_id` and a nullable `idp_connection_type` (`AzureSCIMV2` or `OktaSCIMV2`, for instance), and their actor type is `scim_directory_sync_actor`.